Idris wants to contribute a long explanation and two new samples to Anthropic's guide for writing Claude Code slash commands. His first instinct is to paste everything into the main file, and he stops to check whether that is where it belongs.

The guide is the command-development skill in the plugin-dev toolkit, and its README gives six maintenance rules. SKILL.md stays focused on core fundamentals. Detailed specifications move to `references/`. New material for different use cases is added under `examples/`. Frontmatter is updated when new fields are added. The imperative/infinitive form is used throughout. Examples are tested to confirm they work with current Claude Code.

So Idris puts his explanation in `references/` and his samples in `examples/`, and runs the samples first. The split fits the skill's progressive disclosure, in which Claude loads references and examples as needed for the task.